Prefill means ending a Messages API request with an assistant turn that is already partly written. Claude Opus 5.6 does not accept it: a request whose final turn is a prefilled assistant message returns a 400 error. The change affects code that migrates from Claude Opus 4.5 or Claude Opus 4.1. Two replacements are available, structured outputs and instructions placed in the system prompt.